Every Monday a newsroom's sports desk got an automatic standings summary from Cowork, until it stopped. A developer at the paper, which uses Claude Enterprise, tries to find out who removed the recurring job and what its past runs produced.

The Compliance API cannot answer either question after the fact. No endpoint lists an organization's Cowork scheduled tasks or Claude Code cloud scheduled tasks, and the Activity Feed, the API's record of who did what and when, has no entry for a user creating, editing, or deleting one. Deleting a task also deletes the sessions that its runs started, and deleted remote sessions are not recoverable.

While a Cowork task still exists, its cloud runs appear as remote sessions, and each session's `scheduled_task_id` identifies the task. Exporting those transcripts regularly preserves the output. Runs of Claude Code cloud scheduled tasks are usually not returned, unless they belong to a project in the new projects experience.